**`WEBHOOK_URL` in the Zoom plugin's scribe skill**

`WEBHOOK_URL` is an optional environment variable of the scribe skill in the Zoom plugin, a partner-built plugin in Anthropic's knowledge-work-plugins GitHub repository. It holds a public HTTPS callback address for batch notifications. The skill's environment-variable reference says the value should be a public HTTPS endpoint that the developer controls.

```bash
export WEBHOOK_URL="your_public_https_endpoint"
```